**Reasoning after each tool result**

In a Claude API workflow that involves tools, new information arrives every time a tool returns a result. Claude's reasoning isn't limited to the start of such a task, because it can think again once each result comes back. Claude Platform calls this interleaved thinking, a form of its thinking feature that applies when tools are in use.